# How to give line-by-line feedback on Claude's edits in Claude Code Desktop

Claude Code runs in the **Code** tab of the Claude Desktop app, where each conversation is a session. Once Claude has edited your code, the diff view shows the modifications one file at a time, so you can check them before a pull request exists.

1. **Open the diff.** Find the **Changes** card in the session details panel, the set of cards beside the chat, and click the line counts, such as `+12 -1`. Selecting **Changes** opens the same view. In a cloud session, the diff against the base branch can omit changes that haven't been pushed yet.
2. **Make room to read.** The diff is one of the Code tab's panes. Drag its tab or the handle at its top to move it, and drag an edge to resize it. With a second screen, pop the diff out into its own window; Claude continues working in the main window, and you can dock the pane back afterward. The pane layout requires Claude Desktop v1.2581.0 or later.
3. **Add a comment.** Hover over a line, click the **+** that appears next to its line number, type your feedback, and press **Enter**. Repeat for every line that needs a note.
4. **Send the comments together.** Press **Cmd+Enter** on macOS or **Ctrl+Enter** on Windows. **Enter** adds one comment, while this shortcut submits all of them at once.
5. **Review the result.** Claude reads the comments, makes the requested changes, and presents them as a new diff.

To close the pane that has focus, press `Cmd+\` (Cmd and backslash) on macOS or `Ctrl+\` on Windows.